The TLS secret `cma-egress-ca` in the `cma` namespace holds the certificate and key of the certificate authority for the self-hosted Claude Managed Agents egress gateway on Kubernetes. A configmap of the same name in `cma-server` holds just `ca.crt`:

```bash
kubectl -n cma create secret tls cma-egress-ca --cert=egress-ca.crt --key=egress-ca.key
kubectl -n cma-server create configmap cma-egress-ca --from-file=ca.crt=egress-ca.crt
```

Both namespaces also receive the secret `cma-egress-gateway-key`, storing one shared `openssl rand -hex 32` value under `gateway-key`. Afterward, delete `egress-ca.key`, since it allows impersonating any website to the sandboxes.